**Briefing: what Claude can look up through the Anrok plugin**

*What it is.* The Claude marketplace lists a plugin called Anrok (claude.com/marketplace/plugins/anrok), through which Claude can both read Anrok tax data and update it. This briefing concentrates on the reading.

*What becomes readable.* Once the plugin is connected, Claude has read access to Anrok customers, product mappings, filings, nexus status, transactions and exemption certificates. The access comes through tools, each a named operation that Claude can call.

*Filings.* Four tools cover filings: `list_filings`, `get_filing_summary`, `list_filing_remittances` and `list_filing_transaction_ids`. None of them has a `create_` name.

*Customers.* The lookup tools are `get_customer` and `list_customers`. A third customer tool, `create_customer`, completes the group.

*Products.* Four of the five product tools are named as lookups: `get_product`, `list_products`, `list_product_id_mappings` and `list_product_tax_categories`. The fifth is `create_product`. Product mappings, one of the six readable data types, appear by name in `list_product_id_mappings`.

*Nexus status, jurisdictions and currency rates.* The tool named for nexus status is `get_nexus_status`. Two further tools cover subjects beyond the six data types above: `list_jurisdictions` and `get_currency_conversion_rates`.

*Proportions.* Of the 24 tools in the Anrok plugin, eight begin with `get_` and nine begin with `list_`, which makes 17 named as lookups. The other seven begin with `create_`, `archive_` or `estimate_`.